**Checking the execution permission for web search**

Three variants cover the permission under which an agent's web search tool is executed, and they are named `always_allow`, `always_ask` and `auto`. Each is an empty nested schema, so there are no further fields to read inside it. A Terraform configuration that lists agents with the Anthropic provider's `anthropic_beta_agents` data source finds these read-only variants in the web search tool's `permission_policy` block, whose full path is:

```
items.tools.agent_toolset_20260401.configs.web_search.permission_policy
```